**Q: I do transactional work, mostly contract review, and never go to court. The AI cases I hear about are all about work product. What covers my use of Claude?**

Work-product protection may not be the thing to rely on, because it is generally tied to litigation and its scope differs from one jurisdiction to another. For legal work unrelated to litigation, Anthropic says the focus would fall on two other protections. One is attorney-client privilege, where it applies, which covers confidential lawyer-client communications on legal advice. The other is Anthropic's contractual no-training and confidentiality commitments. Neither of these depends on litigation.

This reflects Anthropic's perspective as of June 2026 and is not legal advice, so check with your own counsel how it applies to your jurisdiction and matters.